**Why Claude asks before sending despite "Always allow"**

An approval request can show up although a connector's tool permission is "Always allow" or Claude is running in Auto mode. Neither setting skips the prompt for the first file going to a given connected app, and each app gets its own first-file prompt. Later sends to that app may go through unprompted, as your permission settings determine. This is the expected behavior of file transfers with connectors, Claude's beta feature for exchanging files with apps.